**Making every eval pass teach something**

A full eval run on a Claude-powered app can be wasted in two ways. The change may be so small that even its best outcome falls within the noise floor, so luck mostly decides whether it stays, and repeating this yields no knowledge. Or the change may mix unrelated edits, leaving no way to credit or undo the right one. What works is a single hypothesis about the cause of failures, large enough to show up, and free to modify multiple spots if it needs to. In hill-climbing, testing a single hypothesis at a time is called one idea per round.